A Claude project that used to be public and is now private may have been changed by an in-place upgrade to the Team plan, since that switch happens to public projects when the existing organization finishes upgrading. Colleagues in the organization can be given access by the project's owner, and the place to do that is the Share menu of the project.